**Finding working examples of session store adapters**

Anyone wondering how `append` and `load`, the required methods of a Claude Agent SDK `SessionStore`, translate to an object store, a key-value store, or a relational database or document store can read runnable code for each. Both SDK repositories carry a reference adapter for every one of these storage types. Python developers find them in `anthropics/claude-agent-sdk-python` under `examples/session_stores/`. For TypeScript, the location is `examples/session-stores/` in `anthropics/claude-agent-sdk-typescript`.